**Prompt reference card: what to say to Claude A while building an Agent Skill**

In Agent Skill development, Claude A is the instance that helps write the Skill's `SKILL.md`, and Claude B is an instance that works with the Skill loaded. Each entry pairs a moment with a sample message for Claude A.

**The task is done and worth capturing.** List what belongs in the Skill.
> "Create a Skill that captures this BigQuery analysis pattern we just used. Include the table schemas, naming conventions, and the rule about filtering test accounts."

**The draft explains too much.** Look for explanations Claude doesn't need.
> "Remove the explanation about what win rate means - Claude already knows that."

**The content is poorly arranged.** Request better information architecture.
> "Organize this so the table schema is in a separate reference file. We might add more tables later."

**A first test exposed a miss.** Run a fresh Claude B on related use cases, and see whether it finds the right information, applies rules correctly and handles the task successfully. Report failures in specifics.
> "When Claude used this Skill, it forgot to filter by date for Q4. Should we add a section about date filtering patterns?"

**A rule is present but was overlooked.** Share the current `SKILL.md` with your observation.
> "I noticed Claude B forgot to filter test accounts when I asked for a regional report. The Skill mentions filtering, but maybe it's not prominent enough?"

Review the recommendations that come back. They might include making the rule more prominent, changing "always filter" to "MUST filter," or restructuring the workflow section. Apply the refinements, then try Claude B on similar requests.